**Q: What is `sector-seeds.md` in the S&P Global plugin for?**

It is the "Sector Seed Companies Reference", a file used by the funding-digest skill of the partner-built S&P Global plugin in the GitHub repository anthropics/financial-services. Its path is `plugins/partner-built/spglobal/skills/funding-digest/references/sector-seeds.md`. The file holds lists of seed companies arranged by sector. When a user names a sector, such as cybersecurity or climate tech, but no specific companies, the skill takes the matching seeds to bootstrap a company universe, meaning the set of companies it will look at. A cybersecurity request, for example, would start from names such as CrowdStrike, Wiz and Snyk.